The number formats in S&P Global's earnings-preview-beta report template are fixed by type of value:

- Revenue: 1 decimal in $B ("$152.3B"), no decimals in $M ("$4,521M")
- EPS: 2 decimals ("$1.47")
- Margins: 1 decimal with % ("24.5%")
- Growth rates: 1 decimal with a +/- sign ("+5.2%", "-3.1%")
- Market cap: 1 decimal in $B ("$562.1B")
- Stock prices: 2 decimals ("$172.35")
- P/E ratios: 1 decimal with an 'x' suffix ("25.3x")

These conventions apply to the single-company earnings preview HTML report that the skill produces.